When you know the ID of one CA certificate attached to a tunnel and want to read its record from the Claude API, send a GET request whose path holds both the tunnel's ID and the certificate's ID:

```
GET /v1/tunnels/{tunnel_id}/certificates/{certificate_id}
```

That operation is called Get Tunnel Certificate, and it returns the one certificate you named. It belongs to the research-preview Tunnels API, which can change with no deprecation period and requires `anthropic-beta: mcp-tunnels-2026-06-22` as a request header.